Concert seats sell out fast, so a ticket-alert app lets Claude, on `claude-opus-5`, check venue sites in a browser the app runs. When a page fails to load, the developer's code throws an exception and Claude never learns what happened.

With the browser use tool (`browser_toolset_20260801`) on the Messages API, the application executes each member tool call, such as `navigate`, and reports a failure as an ordinary error `tool_result`. That result sets `is_error: true`, explains the problem in text, echoes `"toolset_name": "browser"`, and omits the `browser_state` block, the structured report of tabs and state changes.

```json
{
  "type": "tool_result",
  "tool_use_id": "toolu_01LeUTyqkhRxBFq1QTG3pkwN",
  "toolset_name": "browser",
  "is_error": true,
  "content": "Error: Navigation to https://example.com/status timed out after 30 seconds. The page may be unavailable."
}
```

A tab that opened during the failed call shows up in the `tabs` list of the next successful result instead.